Creating a new chat in a project or changing its knowledge base counts as updating that project in Claude. For an Enterprise plan organization with a custom retention period, this matters because a project's period is measured from its most recent update. Either action therefore sets a new starting point. This is how the custom data retention controls apply their last-observed-activity rule to projects.